**Identifying what Anthropic did to an organization**

A suspension of the whole organization shows up in a compliance review notice as `organization_banned`. A warning that Anthropic sent to the organization by email shows up as `warning_letter`. When the value is `other`, you have to read the notice's `message`, because nothing else names the action. These values are the `type` of the `action` object, which notices of kind `action_taken` carry in List Review Notices responses from the Claude API's beta Compliance API.